**`CLAUDE_CODE_DISABLE_FEATURE_FLAGS` on a self-hosted runner**

`CLAUDE_CODE_DISABLE_FEATURE_FLAGS=1` disables feature-flag fetching and requires Claude Code v2.1.319 or later. It is related to the telemetry controls but does a different job: on a self-hosted runner, the process that executes cloud sessions in a self-hosted environment (public beta on Team and Enterprise plans), telemetry stays on unless `DISABLE_TELEMETRY` is also set.

```bash
export CLAUDE_CODE_DISABLE_FEATURE_FLAGS=1
```